After several test tasks, the author of an Agent Skill on Claude Platform notices that Claude never opened one bundled file. Either the Skill might not need it, or the main instructions might point to it poorly; this pattern is "ignored content". The author also sees that Claude passed over a reference to an important file. Making that link more explicit or giving it more prominence might fix the problem, which goes by the name "missed connections".